To cut down on requests, an interior-design app queues outgoing events and flushes them together. Most batches go through, but a batch holding a customer's new note plus a statement of the desired result is sometimes refused with a 400.

The app runs a Claude Managed Agents session (beta, header `managed-agents-2026-04-01`) created with async tools, via the `async_tools` field. The refusals happen when the session is at `requires_action`. In that state, the API rejects a `user.message` event if the same request also carries a `user.interrupt` event or a `user.define_outcome` event.

Each combination has its own fix:

- `user.interrupt`: send it in a request of its own, apart from the message.
- `user.define_outcome`: answer the calls first, and define the outcome afterward.

The queue's flush logic needs to look at the session's status and split or delay these events accordingly.